**Q: I wrote `message := client.Messages.New(params)` with Anthropic's Go SDK, expecting one thing in and one thing out. What did I miss?**

You missed one argument and one return value. `client.Messages.New` takes a context first, and the Claude API quickstart passes `context.Background()` there. The second argument is an `anthropic.MessageNewParams` struct, in which the quickstart fills `Model`, `MaxTokens` and `Messages`. The method returns a message and an error, so the assignment needs two names on the left.

```go
client := anthropic.NewClient()

message, err := client.Messages.New(context.Background(), anthropic.MessageNewParams{
	Model:     anthropic.ModelClaudeOpus5_6,
	MaxTokens: 1000,
	Messages: []anthropic.MessageParam{
		anthropic.NewUserMessage(anthropic.NewTextBlock("Suggest a name for a bakery.")),
	},
})
if err != nil {
	log.Fatal(err)
}
```

The error check comes before any use of `message`. The quickstart stops on a non-nil error with `log.Fatal(err)` and only then reads the reply.